**Q: Will `subscribe()` on an async Claude stream tie up my calling thread? And can I pick the threads myself for a single call? Java SDK.**

It won't block the current thread. By default, async streaming in the Anthropic Java SDK runs on a dedicated cached thread pool `Executor`, and each client has its own. To put one stream on different threads, supply your executor as the second argument to `subscribe()`:

```java
import java.util.concurrent.Executor;
import java.util.concurrent.Executors;

Executor executor = Executors.newFixedThreadPool(4);
client.async().messages().createStreaming(params).subscribe(
    chunk -> IO.println(chunk), executor
);
```

That executor is used for this stream in place of the client's default pool. `params` is a `MessageCreateParams`, and `IO.println` needs JDK 25; use `System.out.println` on earlier versions.